**Q: How long is a Claude Tag oncall handoff supposed to be, and what's in it?**

The default report template for the `oncall-handoff` skill, part of Anthropic's claude-tag-oncall plugin, has five sections: TL;DR, Open items, Incidents, Alerts and pages, and Notes for next oncall. A quiet window produces fewer than five, because empty sections are removed. For overall length the template sets a practical test measured on a phone. In its words: "If the report does not fit on two phone screens, something in it is not carrying its weight." A team that defines its own handoff template can override this layout.